An F1 score of 77.3%, up from 69.8%, is what Claude Opus 4.6 reached once dynamic filtering of search results by code was enabled, and Claude Sonnet 4.6 climbed to 59.4% from 52.6%. F1 balances precision and recall. Anthropic reported these numbers on February 17, 2026, for a benchmark whose research queries each have many correct answers that must all be found by web search: DeepsearchQA.